# Guidelines for Authors of Reusable Modules for the Anthropic Terraform Provider

A shared module may be called from root modules that target different platforms. These guidelines apply to modules built on Anthropic's beta Terraform provider.

**Declare the provider's address.** Each module repeats the `required_providers` entry with `source = "anthropics/anthropic"` and omits `version`, leaving that to the root module. If the entry is missing, `terraform init` tries `hashicorp/anthropic` and stops.

**Say which platform the module supports.** Resource availability varies. On Claude Models on Google Cloud (Anthropic managed), fewer resources exist. A caller there sets `platform = "google_cloud"`, `google_cloud_project` and `workspace_id`, the provider works with Google Cloud credentials, and `organization_id` and `profile` are refused.

**Build Bedrock modules from Bedrock types.** Claude Managed Agents on Amazon Bedrock uses only the provider's Amazon Bedrock types. The caller's provider block has no `organization_id` and looks like this, with both variables declared:

```hcl
provider "anthropic" {
  platform       = "bedrock"
  aws_region     = var.aws_region
  aws_account_id = var.aws_account_id
}
```

The module's README should list the runtime conditions: Terraform runs as an IAM role (an IAM user won't do), and `AWS_BEARER_TOKEN_BEDROCK` is unset, because the provider stops otherwise.

**Use Bedrock values for Bedrock agents.** The model input expects an inference profile ID such as `us.anthropic.claude-sonnet-5-5`. If the module offers a memory store option, enabling it must add `{ memory_toolset_20261030 = {} }` to the agent's `tools`, which the agent needs in order to use the store.